Salesforce's trust boundary fully contains Claude: Claude traffic stays within Salesforce-managed virtual private clouds, under Salesforce's existing security controls. According to Anthropic's Salesforce case study, this arrangement is what lets regulated customers in financial services, healthcare, and life sciences run agents on Claude. Salesforce named Claude the first model fully contained in this way in October 2025.